Thirty days of data retention is required by Claude Opus 5.6 and by Claude Fable models, and that gives some Apple developers a reason to review their App Store privacy details. The review applies when an iOS or macOS app uses one of those models. Calling them became possible on January 5, 2027 for apps on those two platforms that use App Attest.